**A classifier's definition cannot be used** is a title on the **Claude Approvals** check, which reports who still has to approve a GitHub pull request. It calls for fixing the classifier's definition on the default branch. To learn why the definition is refused, look at a pull request that changes it, because such a pull request shows the reason. The similar title **A classifier definition is not valid** differs: it calls for a fix in the pull request that displays it.